A travel site's QA agent installs the project's pinned release of its browser automation library, and from then on the tests can't find a browser to launch. In a Claude Managed Agents (beta) cloud sandbox, this follows from replacing the pre-installed Playwright. A different Playwright version looks for a browser build that is not present in the sandbox.

The remedy is to drop that install step and have the agent use the Playwright packages already provided for Python and Node.js. They find Chromium under `/opt/pw-browsers` through the `PLAYWRIGHT_BROWSERS_PATH` variable that the sandbox sets.

The team's cross-browser plan needs a second adjustment. Firefox and WebKit are not installed in `cloud` environments, so tests that rely on the pre-installed browser should target Chromium.